**Q: What's the one-liner to launch Claude Code with outside reads blocked except for a single folder?**

Pass both keys together in the `--settings` flag:

```bash
claude --settings '{"permissions":{"blockReadsOutsideWorkingDirectories":true,"blockReadsExemptPaths":["/opt/shared/reference-docs"]}}'
```

Here `blockReadsOutsideWorkingDirectories` makes Claude's file tools refuse reads beyond your working directories, and `blockReadsExemptPaths` carves out `/opt/shared/reference-docs`. Swap in your own absolute path. Reads of that folder by the file tools then follow your permission rules and mode, while sandboxed commands gain nothing from the exemption. You need Claude Code v2.1.315 or later for `blockReadsExemptPaths`, and it has no effect with `--restricted`, or in a background session on v2.1.323 or later.